**Sentry authentication failures in the autofix quickstart, compared**

Sessions in Anthropic's Sentry autofix quickstart for Claude Managed Agents reach the hosted Sentry MCP server with an OAuth grant that `npm run sentry-login` saves to a vault. Signing in again cures some authentication failures and does nothing for others.

| Failure | Cause | Does `npm run sentry-login` help? |
|---|---|---|
| Server exits with "no Sentry credential" | The login never ran, or targeted a different vault | Yes, and it replaces the old credential |
| `mcp_authentication_failed_error` on the first fix, or `validation status invalid` printed by the login | The credential URL differs from `agent.yaml`, or the organization rejects the user-bound MCP OAuth token (SSO enforcement or a similar policy) | Compare the URLs first. If they match, no |
| `mcp_authentication_failed_error` after earlier fixes worked | Refresh failed: the grant was revoked, or the Sentry session behind it lapsed | Yes |
| 403 from Sentry inside a tool result | The grant lacks the skill, or the organization rejects user-bound OAuth tokens | Run it and approve **Inspect Issues & Events** and **Seer** |

The same error name has two meanings, and timing separates them. For the later case, `ant beta:vaults:credentials mcp-oauth-validate` shows which step is failing. For a first-fix failure with matching URLs, or a 403 that persists, the quickstart points to "Known limitations" in its README.

Switching to an API token fails for a header reason. A `static_bearer` vault credential sends `Bearer`, while the hosted server accepts user tokens only as `Authorization: Sentry-Bearer`. The quickstart says not to change the credential type.

The login can also refuse a token that is too broad. If it reports a scope outside `SCOPES` in `src/sentry-login.ts`, the script says Sentry "granted more than this quickstart asked for", stores nothing, and leaves the old credential untouched.